**Why MCP features get designed twice**

As the 2026-11-16 roadmap describes it, Model Context Protocol (MCP) SDKs carry two transport pipelines, and servers must check that metadata in HTTP headers agrees with the same metadata in message fields. A feature built on HTTP also fails to work for local servers unless it gets its own design for stdio (stdin/stdout). The cause is MCP's growing use of HTTP headers and status codes for transport-level information. Remote MCP servers became ordinary HTTP workloads with the 2026-07-28 release.